**What does "Claude Code did not run this command" mean?**

*New user here. I saw `Claude Code did not run this command` and stopped reading because it looked like a generic failure. Is there one standard fix I should memorize?*

No single fix covers it, because the useful part comes later in the line. Claude Code prints the reason after the colon that follows `Claude Code did not run this command`. Read that reason first. If it names a fix, follow that fix.

When you ask a colleague for help, copy the whole message, including the text after the colon, since the opening words alone don't say why the command was held back. This advice applies equally in the CLI, the Desktop app and cloud sessions.